After deleting the whole `sshHostAllowlist` key from his company's Claude Desktop configuration, Mateo expected the analysts' SSH remote sessions on the data server to close. They kept running.

That key lists the hosts that Claude Desktop may reach over SSH. From version 19.28495.1, removing a host normally ends the sessions running there within minutes, but Claude Desktop ends nothing where it can't be sure of the list. Examples of such cases:

* The whole key is deleted.
* The list comes from a per-user Windows policy.
* The list comes from a configuration that the user applied locally.
* A Linux configuration file has a key that the release doesn't know.

Removing only a jump host, the bastion that a connection passes through, ends nothing either. Mateo can keep the key and remove the host from it, or write `[]` to end sessions on every host.